Credits that don't appear right after a purchase on self-serve Claude Enterprise may be waiting on a bank payment. On this plan, usage is prepaid with credits, and an organization can pay for those credits from its bank just as it pays its subscription invoices. Such credits reach the account only once the transfer has settled, not at the moment of purchase. This behavior applies to credit purchases made by ACH bank transfer.